A guesthouse owner has a visitor standing at the front desk, and the two of them share no language. So far they have been typing sentences into a phone and passing it across the counter, which is slow and awkward for sorting out a late checkout.

For this, Claude offers live translation, which a user can use on their phone to talk in person with someone who speaks another language. It fits because the owner's goal is a face-to-face exchange with another person.

Claude's voice mode addresses a different need. It is for holding a spoken conversation with Claude itself, in which the user speaks and hears Claude's responses. When the aim is to talk with the guest across the desk, the owner should pick up the phone and use live translation.